**If Claude runs out of output tokens halfway through a tool call, will my Go handler get a half-written input?**

*My tool updates inventory rows, so a truncated call worries me. I'm also unsure whether paused turns are my job.*

With the Go SDK's beta tool runner (`BetaToolRunner`), your handler won't be invoked for that call. The runner doesn't run a tool call that `max_tokens`, the output limit on a Claude API request, cut off.

Paused turns are handled as well. A response stops with `pause_turn` when a server-side tool hits its iteration limit, and the request has to be sent again to continue. The runner resumes a `pause_turn` by itself. In a manual loop you would check for `anthropic.StopReasonPauseTurn` and re-send in your own code.